**Does the Smarter Drafter MCP just expose one "draft a document" tool to Claude?**

No, it provides six. The Smarter Drafter plugin's listing in the Claude marketplace names them as `create_submission`, `get_fields_by_form`, `get_submission_generated_documents_url`, `search_forms`, `submit_submission`, and `update_submission_answer`. Two of the names refer to forms and four refer to submissions. They belong to a connection between Claude and a firm's document automation engine, in which Claude identifies an automation in the user's Smarter Drafter account, retrieves its field schema, asks the required questions, and returns the finished document as PDF, DOCX, or EML.